**Giving Claude Tag complete S3 access in a region**

S3 requests from the AWS CLI and SDKs go sometimes to the plain regional host and sometimes to a subdomain of it, such as `example-reports.s3.us-west-2.amazonaws.com`. A Claude Tag AWS role connection should therefore allow both `s3.us-west-2.amazonaws.com` and `*.s3.us-west-2.amazonaws.com`, and the same pair for any other region in use. The wildcard alone isn't enough, because it stops at subdomains and never matches the bare host. In `us-east-1`, some tools still reach S3 through the older global address, so `*.s3.amazonaws.com` belongs there too. All of these go in the **Allowed AWS hosts** field.